**Q: We built auth middleware a few prompts ago and now I want permissions on top of it. Is it worth mentioning the middleware again by name, or is that redundant?**

It is worth mentioning. Anthropic's article "How to scale agentic coding across your engineering organization" lists this among its prompting habits: when a request to an agentic coding tool builds on an earlier step, refer to that previous work explicitly. Its sample prompt covers almost exactly your case: "Using the authentication middleware from earlier, now add role-based permissions." The first half of that sentence points to the component already built, and the second half states the new objective, so the tool is told both what to build on and what to add.